Priya manages a six-person sales team at a logistics software company. Every question about a customer sends someone out of Slack, into the CRM, and back again with a pasted screenshot. By the time the screenshot arrives, the conversation has moved on.

Claude Tag fits this problem for sales and customer-success teams. It pulls account and deal state from a connected CRM into the Slack channel where the team already talks about that customer. Priya's reps can get three kinds of result this way: an answer about an account inside the thread, a brief before a call, and a pipeline digest scheduled to post every week. Each starts as a Slack message to `@Claude` in the account or deal channel. The channel needs a Go-to-market connection, such as Salesforce, HubSpot or Gong, because that connection supplies the records.